Access Transparency is worth checking in two places before a platform sends Claude requests for a customer who has no Enterprise Frontier Safeguards (EFS): on the workspace without EFS, and on the organization as a whole. When it's on in either place, Anthropic can refuse the requests. The cause is the customer's user profile, which is left unmarked and isn't approved. A platform in this position should ask its Anthropic account team how to serve these customers before any such request goes out.